Halfway through planning a vegetable garden, a landscaping app's lead agent realizes it needs one more detail from the helper that studied the site's soil report twenty minutes earlier. The developer assumed that helper's memory was gone and began writing code to paste its old findings into a fresh request.

That code can be dropped in a Claude Managed Agents (beta) multiagent session. There, a coordinator agent delegates to subagents, and each subagent works in its own thread, an event stream holding its own conversation history. Threads are persistent. The coordinator can send a follow-up to a subagent it called earlier, and that subagent retains its prior turns.

So the coordinator can return to the soil subagent with a short question such as "which beds drain worst?", and the subagent answers with its earlier reading of the report still in its history.